**Troubleshooting: a sub-agent's extraction looks thin or stops early**

This entry concerns the sample output of the Claude Cookbook recipe "Using Haiku as a sub-agent" (published March 13, 2024), where Claude Haiku 5.5 sub-agents extract information from Apple's quarterly earnings PDFs. Two different gaps appear in the Q2 FY2023 extraction, and they should not be confused.

*Symptom 1: management's reasons for the sales changes are missing.* This gap comes from the input. The Claude Haiku 5.5 sub-agent reported that the PDF contained only condensed consolidated financial statements (balance sheet, income statement and cash flow statement). It had no Management's Discussion and Analysis (MD&A), the commentary that typically explains what drove sales. The sub-agent said the qualitative factors cited by management were "not available in this document", and it built its key-contributor analysis from the reported numbers. For example, it named Mac's 31.3% drop as the largest driver of the overall decline.

*Symptom 2: the text breaks off.* This gap is in the extraction itself. The Geographic Segment Performance list stops partway through its first item, and the closing tag follows at once:

```
### Geographic Segment Performance:
- **Americas:** Declined 7.6% in Q2 ($37.8B vs. $40.</info>
<info quarter="Q1"># Apple Inc. Earnings Extract – Q1 FY2023
```

*How to locate it.* The extractions are displayed in sequence, each enclosed in an `<info>` XML tag labeled with its quarter. The text just before a closing `</info>` shows whether that quarter's report finished. Here it did not, so a sub-agent's extraction can be incomplete even when its tag is properly closed.